**How to prepare a Standard and Premium seat plan for usage-based Claude Enterprise**

This procedure is for Claude Enterprise organizations on the legacy seat-based plan, the one with Standard and Premium seats.

1. **Know what you have today.** Each seat costs a flat monthly fee with a usage allowance built in. Members who exhaust their seat's included limits can carry on working through usage credits.

2. **Know what replaces it.** The plan moves to the usage-based single Enterprise seat model when the contract next renews. Under that model the seat fee includes no usage, and consumption is charged separately.

3. **Decide on timing.** Renewal is the default date. If you want to migrate sooner, reach out to your Anthropic Contact or the Anthropic Sales team.

4. **Review spend limits before the move.** Go to Organization settings > Usage and look at all three kinds: organization, group, and individual. A spend limit caps how much can be spent before usage stops.

5. **Judge each limit against total usage.** After the move, limits count all usage, not just usage credits. A figure chosen to cap only the work that spilled past a seat's allowance will then be measured against everything that the person, group or organization consumes. A low limit can therefore block users quickly.

Consider an engineer whose individual limit was kept small because the Premium allowance covered most of her work. Once her organization is on the single Enterprise seat, there is no allowance in front of that limit, and all of her usage counts toward it. Her limit is the kind to revisit in step 4, ahead of the migration.